`ANTHROPIC_ADMIN_KEY` is the shell variable for a Console Admin API key used with Claude's Compliance API:

```bash
export ANTHROPIC_ADMIN_KEY=sk-ant-admin01-...
```

Its name is deliberately different from the variable for a Compliance Access Key, so that provisioning both does not overwrite one with the other:

```bash
export ANTHROPIC_COMPLIANCE_ACCESS_KEY=sk-ant-api01-...
```

Anthropic's cURL examples for the Compliance API read `$ANTHROPIC_COMPLIANCE_ACCESS_KEY`. When you call the Activity Feed with an Admin API key, substitute `$ANTHROPIC_ADMIN_KEY`.